**Am I right that with Lumin in Claude I can call off a signature request after sending it, and not just send new ones?**

Yes. The Lumin extension in the Claude marketplace handles signature requests with three separate tools, and one of them is for canceling. `send_signature_request_on_lumin` sends a request. `get_signature_request_on_lumin_by_id` retrieves an existing request by its ID. `cancel_signature_request_on_lumin_by_id` cancels a request, again identified by its ID. As the `_by_id` endings show, both retrieving and canceling work on one specific request, so you need that request's ID. Lumin's listing describes this set as managing signature requests from start to finish.